A freelance automation consultant named Hana prefers the editor on her own laptop. The Anthropic Computer Use Demo from the anthropics/claude-quickstarts repository runs inside a Docker container, and she wants her changes to reach the code in there.

The demo's development `docker run` command handles this with a mount, which makes a folder on the host (her laptop) appear inside the container:

```bash
docker run \
    -e ANTHROPIC_API_KEY=$ANTHROPIC_API_KEY \
    -v $(pwd)/computer_use_demo:/home/computeruse/computer_use_demo/ \
    -v $HOME/.anthropic:/home/computeruse/.anthropic \
    -p 5900:5900 \
    -p 8501:8501 \
    -p 6080:6080 \
    -p 8080:8080 \
    -it computer-use-demo:local
```

The first `-v` line mounts the local Python module for development. The path before the colon is the `computer_use_demo` folder under her current directory, and the path after it, `/home/computeruse/computer_use_demo/`, is its location in the container. With that mount in place, Hana can edit the files from the host.